Lena leads a development team at a Claude Enterprise fintech and has two questions about a plugin release: what is inside it, and whom to ask about it. Both can be read from the response of Get Plugin Version (`GET /v1/organizations/plugins/{plugin_id}/versions/{version}`) in the Claude Plugins API, which only Claude Enterprise organizations can use. An excerpt of a sample response:

```json
{
  "components": [
    {
      "description": "description",
      "name": "review-pr",
      "type": "skill"
    }
  ],
  "created_by": {
    "email_address": "user@example.com",
    "type": "user_actor",
    "user_id": "user_01WxYzAbCdEfGhJkMnPqRsTu"
  }
}
```

The `components` field is an array, and its entry carries `name`, `description` and `type`. Here it lists a component named `review-pr` of type `skill`. The `created_by` object in this sample has the type `user_actor` along with a `user_id` and an `email_address`, which gives Lena a person to contact.